Round five of a trivia-game host's prompt had the best comic timing, but the project is now on round nine. With only diffs to go on, the developer would have to start from the original file and apply patches one through five by hand just to read that version.

Eval hill-climbing (`/claude-api hillclimb`), the loop of changing a Claude-powered app and re-running a fixed eval, avoids that work by saving two things per round. One is the diff. The other is a snapshot of the full post-change artifact, meaning the system prompt, skill file or whatever is being iterated on. Both go in the round's directory, `vN/`:

```
vN/change.patch
vN/skill.md
```

If the trivia host's instructions live in a skill file, round five's complete text is in `v5/skill.md`. Any round can be inspected on its own, without replaying patches.